**Lots of the structured outputs guidance is marked as covering newer models. Is any of that still relevant to Claude Fable 5.1?**

*I'm short on time and just want the list of exceptions.*

There are three. They sit inside material that Anthropic wrote for models later than Claude 5.5, yet they also hold for Claude Mythos Preview and models numbered 5.5 or lower, Claude Fable 5.1 included:

1. Run tools only at `tool_use`. This advice appears in the troubleshooting entry "A strict tool call is missing or cut off."
2. Follow the warning in the Strict tool use guide about when to run tool calls. Strict tools are the ones defined with `strict: true`.
3. Be ready for the 429 error described under "Schema compilation" in the schema rules.

The rest of that later-model material doesn't describe Claude Fable 5.1.